**Q: One of our contractors uses Claude Code all day with her own Pro login. My admin key should still show her activity in the Claude Code Analytics API, shouldn't it?**

It won't. The Claude Code Analytics API does not include usage from Claude subscription plans. When someone signs in to Claude Code with a plan such as Pro, Max, Team, or Enterprise, that usage is attributed to their claude.ai organization, and this API doesn't return it. The records you receive cover only usage authenticated against your Claude Console organization, so her absence is expected and isn't a bug in your query. Subscription usage has to be tracked another way. Among the alternatives, OpenTelemetry export is the one that works on any plan.